Where does the cache breakpoint go when most tools in a Claude API request load on demand? It goes on one of the tools that load up front. With the tool search tool, Claude discovers tools marked `defer_loading: true` by searching for them, and none of those definitions may hold a breakpoint. Picking a deferred tool for the breakpoint makes the request fail with HTTP status 400. The two properties that conflict are `defer_loading: true` and `cache_control`, so a developer combining prompt caching with tool search sets `cache_control` only on a non-deferred tool.